# Questions and answers: Claude Code errors about hosts, sign-in and subagents

Three Claude Code errors turn on the context of an action: which host a command targets, how the session signed in, and which part of the session is sending.

**Why does Claude Code say `GH_HOST names a host other than github.com`, and what resolves it?**

The `GH_HOST` setting points away from github.com. Ask Claude to state the host on the `gh api` command with `--hostname <host>`:

```bash
gh api --hostname ghe.example.com repos/my-org/my-repo/pulls
```

**Is `GH_REPO names a host other than github.com` handled the same way?**

It takes the same `--hostname` option and one more step. Have Claude swap `{owner}` and `{repo}` in the command for the real owner and repository names, such as `my-org` and `my-repo` above.

**Which sessions can't send cross-session messages under a claude.ai login?**

Cross-session messages go from one Claude Code session to another. A session that authenticates with an API key, an auth token, a profile or workload identity can't send them under your claude.ai login. It reports `this session signs in with an API key, an auth token, a profile or workload identity, so it can't send under your claude.ai login`.

**A subagent returned `Not sent — there was no way to deliver this notification`. What now?**

A subagent is an agent that works apart from the main conversation, and this one had no route for the notification. Have Claude send the notification from the main conversation.